A Mac user who wants to reach Claude from another application without keeping the Claude window in view can do so, provided that Claude Desktop is still running in the background. Visibility of the window is not a condition, but a running app is: if Claude Desktop has not been launched, the shortcuts cannot be used. The feature with this requirement is quick entry, which starts chats, captures screenshots, shares application windows and takes voice dictation from anywhere on the computer.